# Writing keystrokes in Claude Code's keybindings file

Claude Code reads custom keyboard shortcuts from `~/.claude/keybindings.json`, which the `/keybindings` command creates or opens. Each entry maps a keystroke string to an action. The string is built from modifiers, keys and, optionally, a sequence of presses.

**Modifiers.** A modifier is attached to a key with `+`, and several can be stacked:

```text
ctrl+k          Ctrl + K
shift+tab       Shift + Tab
meta+p          Option + P on macOS, Alt + P elsewhere
ctrl+shift+c    Multiple modifiers
```

There are four modifier groups. Control is written `ctrl` or `control`, and Shift is `shift`. The names `alt`, `opt`, `option` and `meta` all mean Alt on Windows and Linux and Option on macOS. The names `cmd`, `command`, `super` and `win` mean Command on macOS, the Windows key on Windows and Super on Linux. That last group is detected only in terminals that report the Super modifier.

**Letters.** Case carries no meaning in a key name. `K` and `k` are one binding, and so are `ctrl+K` and `ctrl+k`. Shift with a letter has to be spelled out, as in `shift+k`.

**Named keys.** These special names are available:

- `escape` or `esc`, and `enter` or `return`
- `tab` and `space`
- `up`, `down`, `left` and `right` for the arrows
- `pageup`, `pagedown`, `home` and `end`
- `backspace` and `delete`
- `wheelup` and `wheeldown` for mouse wheel scroll events

**Chords.** A space between keystrokes makes a chord, a sequence pressed one after another. `ctrl+k ctrl+s` means pressing Ctrl+K, releasing it, and then pressing Ctrl+S. Every keystroke must follow the previous one within 3 seconds. After a longer pause, Claude Code cancels the chord and shows a brief notice.